A sample test run with 245 passed, 3 failed, 2 skipped and 87.3% coverage illustrates one command of a Claude Code example plugin; that sample also lists untested files and failed-test details.

```
> /test
Running test suite...

Test Results:
  ✓ 245 passed
  ✗ 3 failed
  ○ 2 skipped

Coverage: 87.3%
```

A companion sample groups lint findings, with file and line numbers, under Critical Issues, Warnings and Style Suggestions. Both are invoked as slash commands in a `claude` session. They are `/test` and `/lint` from `code-quality`, the standard plugin example in the plugin-structure skill of Anthropic's plugin-dev plugin.